**Q: Where do I see installed plugins and turn one off? Claude Desktop, Claude for Government.**

Use the Plugins page, which you open from **Plugins** in the sidebar (earlier versions label it Customize). It lists the plugins that are already installed. A plugin is a package of skills and commands, and when you open one from the list you can see the skills it contains and switch the plugin on or off.

That page is also where you get more. Look through what your organization offers and install the plugins you want. If a plugin you expected isn't there, ask your organization's owner.